Mobile users and organizations gained access on separate dates in July 2025. Anthropic recorded availability on the iOS and Android apps on July 21, 2025, and on Team and Enterprise plans ten days later, on July 31, 2025. Both notices were added as updates to the June 25, 2025 announcement of AI-powered artifacts in the Claude app.